**Per-model resolution across Claude Code settings files**

For most lists, Claude Code pools the entries from every settings file that defines them. One key is decided model by model instead: the question of which file's value applies is answered separately for each model, and `effortLevel` is taken into account in the same step. The key handled this way is `modelSettings`, so ordinary list merging is the wrong expectation when it appears in more than one file.